**Tool call is missing a required field. Does my MCP server have to fail it?**

No. Under MCP SEP-2322 (Multi Round-Trip Requests, created 2026-02-03), the server can ask for the value by returning `"resultType": "input_required"`. The result holds an `inputRequests` entry with `method` set to `elicitation/create` and `params` containing a `message` and a `requestedSchema`. Here a server asks for the Resolution field needed to resolve an Azure DevOps bug:

```json
"result": {
  "resultType": "input_required",
  "inputRequests": {
    "resolution": {
      "method": "elicitation/create",
      "params": {
        "message": "Resolving Bug #4522 requires a resolution. How was this bug resolved?",
        "requestedSchema": {
          "type": "object",
          "properties": {
            "resolution": {
              "type": "string",
              "enum": ["Fixed", "Won't Fix", "Duplicate", "By Design"],
              "description": "Resolution type for this bug"
            }
          },
          "required": ["resolution"]
        }
      }
    }
  }
}
```

The current MCP specification takes precedence over the SEP's recorded design.